**Reading a conversation log: how `messages` grows during a parallel tool call**

This log comes from a travel app on the Claude Messages API, running Claude Sonnet 5.6 with one client tool, `get_weather`, that the app executes itself.

**Request 1** holds a single `user` message asking for the weather in San Francisco and Boston.

**Response 1** ends with `stop_reason` set to `tool_use`, the signal for a client tool call. Its `content` has two `tool_use` blocks, because parallel tool use, meaning several calls in one response, is allowed by default. Every block has its own unique `id`, the tool's `name` and an `input` object such as `{"location": "San Francisco, CA"}`.

**Between requests**, the app takes `name`, `id` and `input` from each block and runs the matching function in its code base.

**Request 2** carries three messages: the original question, an `assistant` message with Response 1's `content` exactly as received, and one `user` message with a `tool_result` block per call. In Python with the Anthropic SDK, where `run_tool` is the app's own function and returns a string:

```python
results = [
    {
        "type": "tool_result",
        "tool_use_id": block.id,
        "content": run_tool(block.name, block.input),
    }
    for block in response.content
    if block.type == "tool_use"
]
messages.append({"role": "assistant", "content": response.content})
messages.append({"role": "user", "content": results})
```

The `tool_use_id` field copies the call's `id`. A call with `id` `toolu_01A09q90qw90lq917835lq9` is answered by a block with that same `tool_use_id` and, for example, `"content": "15 degrees"`.

**A variant of the log.** Had Request 1 included the following, Response 1 would have held at most one `tool_use` block:

```json
{ "tool_choice": { "type": "auto", "disable_parallel_tool_use": true } }
```

The flag is nested within `tool_choice`, the parameter that governs whether tools are called.